**Our agent's conversation is nearly filling the context window. If Claude stops now, am I guaranteed something to resume with? What about the compaction call?**

There is no guarantee, and the compaction call won't get a token. In the Resumable Messages beta (header `resumption-2026-10-08`), the resumption token that continues a stopped turn is never returned in these cases:

- The request is a compaction request.
- The resuming request wouldn't fit in the context window.
- The resuming request wouldn't fit in the request size limit.

With a nearly full context, the second case is the one to watch. Small outputs aren't certain either, because a short response might not get a token. Other conditions can also prevent one, so check each response for a token before you try to resume.